Several Claude plugins can leave your account at once if they all came from the same marketplace, a source you install plugins from. In claude.ai, they're uninstalled when you remove a marketplace that you added. To get back to where you were, add the marketplace again, then add each plugin you still want. Some marketplaces can't be removed by you at all, and those carry the text **Managed by your administrator** in their menu.